**Q: pip installs for the LlamaIndex router example with Claude?**

The Claude Cookbook RouterQueryEngine notebook (March 1, 2024), a Python example that routes each query to one of several LlamaIndex query engines, installs three packages:

```
%pip install llama-index
%pip install llama-index-llms-anthropic
%pip install llama-index-embeddings-huggingface
```

`llama-index` is the framework itself. `llama-index-llms-anthropic` is the Anthropic LLM integration, which lets LlamaIndex call Claude. `llama-index-embeddings-huggingface` is the HuggingFace embedding integration, needed because the notebook embeds its text with a HuggingFace model. The `%pip` form shown here is how the commands are written in notebook cells.